**Q: Which permission mode should Claude Code be in when I use the Champion Kit plugin? I usually leave it on auto.**

Switch out of auto for this one. The Champion Kit README says to run the plugin in Manual mode (`default`) or accept-edits mode. In those two modes, Claude Code asks before any tool reads a file outside your working directories, such as `~/.ssh`. That includes `repo-scout`, the plugin's read-only helper agent that several commands use to read your repo.

Auto mode and bypass-permissions mode can skip that prompt, so the README says not to use either with the plugin. Of the two recommended modes, only Manual gives you a prompt for every file write.